**Q: I've got an imported Unbounce Classic variant that's all absolute positioning. What in the Unbounce Landing Page Builder plugin for Claude would make it responsive?**

The skill for that job is `mcp-modernize`. It rewrites an imported, absolutely-positioned Unbounce Classic page variant as clean responsive HTML, working through Unbounce MCP, which the plugin reaches with its connector to mcp.unbounce.com. The skill's description says to use it when a user asks to modernize a page or to make a page responsive, among other requests, so your case matches directly. Its starting point is an existing imported Classic variant, and its result is that variant rewritten in responsive HTML.